**Anti-pattern: the hand-built accumulator in Claude API streaming code (Python)**

*How to recognize it.* Code opens a stream with `client.messages.stream()`, the Python SDK's streaming helper, and then keeps its own buffers. A list gathers text fragments, another variable gathers pieces of tool input, and a counter tracks tokens.

```python
parts = []
for event in stream:
    if event.type == "content_block_delta" and event.delta.type == "text_delta":
        parts.append(event.delta.text)
answer = "".join(parts)
```

*Why it is a mistake.* The helper already does this work. The SDK assembles the text, the tool inputs and the usage into a single message, so these should not be collected from events by hand.

*The replacement.* Show the text as it comes, then ask the same stream for the assembled message before leaving the `with` block:

```python
with client.messages.stream(
    model="claude-opus-5-6",
    max_tokens=64000,
    messages=[{"role": "user", "content": "Describe how tides work"}]
) as stream:
    for text in stream.text_stream:
        print(text, end="", flush=True)
    final_message = stream.get_final_message()
    print(f"\n\nTokens used: {final_message.usage.output_tokens}")
```

The buffers are gone. `final_message` holds the full response, and `final_message.usage.output_tokens` gives the number of output tokens.

*Where the pattern does not apply.* Passing `stream=True` to `client.messages.create()` returns only the raw event iterator. That form uses less memory and performs no final-message accumulation. A program written that way finds the token usage and the `stop_reason`, the field that explains why the response ended, in the `message_delta` event, which carries updates about the message as a whole.